**`/code-review`, `/feedback` and `/bug` in Claude Code 2.1.232**

`/code-review`, Claude Code's review command, started running in a background agent at high, xhigh and max effort in version 2.1.232, matching what the other effort levels already did. The `/feedback` and `/bug` commands changed in the same release. Invoked while Claude is responding, they open immediately rather than waiting for the current turn to finish.